Deep into a long Claude Code session on a huge monorepo, Samir saw a notice that Claude had fallen back to another model, and later an error about autocompact thrashing. He couldn't tell whether the two were related.

Claude Code 2.1.286, released September 30, 2026, made that link visible. It improved two messages, the model fallback notice and the autocompact-thrashing error, so that each says when a fallback dropped the context window from 1M tokens to 200K tokens. The context window is how much of the conversation the model can hold at once.

On that version, Samir should read either message for a mention of the drop from 1M to 200K. If it's there, he knows the fallback left his session with the smaller window. Running `claude --version` shows which version he has.